**Rolling out Cowork to Windows laptops. I grabbed the .exe for our MDM package. Good to go?**

Swap it for the MSIX installer. When you deploy the Claude Desktop app for Claude Cowork on Windows, the MSIX package is the one to use, not the .exe. As for how it reaches machines, administrators have two routes: push the installer through your MDM (mobile device management) tool, or allow users to install it themselves. The desktop app is what Claude Cowork needs for work on local files, desktop applications, or the browser. Do this step once identity, access controls, and connectors are all confirmed working for your organization.